Side by side, the settings for a car-dealership lead responder on Azure look almost identical to the values in its Microsoft token, yet Claude access is denied with `Authentication failed`. A closer look shows a missing `/v2.0` in one place and an extra `api://` in another.

Workload Identity Federation compares both values exactly, and these are two common causes of a failed Microsoft Entra token exchange.

The federation issuer's `issuer_url` must match the token's `iss` claim. A v2.0 token carries `https://login.microsoftonline.com/<TENANT_ID>/v2.0`.

The federation rule's `audience` must equal the token's `aud` claim. For a v2.0 token, that is the client ID of the app registration representing the Claude API audience, the bare `<APP_ID>` GUID.

The developer copies both strings from the decoded token into the Claude Console. If its `ver` claim reads `1.0`, the correct values differ: `https://sts.windows.net/<TENANT_ID>/` and an identifier URI such as `api://<APP_ID>`.